**Knowing when an MCP server is waiting for the user**

When an MCP server asks the user for input (an elicitation), a host needs to know that the session is waiting on a person. Release 0.3.280 of the Claude Agent SDK for TypeScript began signaling this with the state `requires_action`, already used for permission prompts. In headless sessions, the release also stopped form questions from outliving their tool call: a pending one is cancelled once that call ends. The state arrives in `session_state_changed` events, which require `CLAUDE_CODE_EMIT_SESSION_STATE_EVENTS=1`.